`EnvironmentWorker`, `work.poller()` and `client.beta.sessions.events.tool_runner()` are the three helpers for self-hosted Claude Managed Agents workers (beta) in the Python, TypeScript and Go SDKs. `EnvironmentWorker` covers polling, setup and tool runs end to end, and suits most cases. `work.poller()` (TypeScript: `new WorkPoller()`; Go: `environments.NewWorkPoller()`) polls the work queue and hands over each claimed session, leaving the handling to you, for example launching a sandbox instead of running tools in process. The tool runner (TypeScript: `client.beta.sessions.events.toolRunner()`; Go: `client.Beta.Sessions.Events.NewToolRunner()`) takes a session ID and a tool list and runs that one session's tool calls, for work already claimed.